**Quick one: what does a Claude Managed Agents session do after `satisfied` versus `needs_revision`?**

They lead in opposite directions. Both are values of `result` on `span.outcome_evaluation_end`, the event that Claude Managed Agents (beta) emits when the grader finishes scoring one iteration against your rubric.

With `satisfied`, the session goes `idle` and the outcome is terminal, so no more work happens on it. With `needs_revision`, the agent starts another iteration, and your client simply keeps listening. In Python, with the event held as a dict:

```python
if event["type"] == "span.outcome_evaluation_end":
    if event["result"] == "satisfied":
        print("outcome finished; session goes idle")
    elif event["result"] == "needs_revision":
        print("agent is starting another iteration")
```

A full handler also covers `max_iterations_reached`, `failed` and `interrupted`.